**Keeping up with Claude's pushes without leaving Slack**

While Claude works through failing checks and reviewer feedback on a pull request, it may push several times, and you can track that progress without visiting GitHub. The trick is to ask for a thread post following each push when you set up the task in Claude Tag. A sentence in the watch prompt covers it:

```text
Post here after each push saying what changed and why.
```

The Slack thread then becomes the place where you follow the pull request.